**Q: What do I gain by sending Claude Haiku 4.5 work through the Batch API? A friend mentioned both a discount and giant outputs.**

The discount applies, but the giant outputs do not. Batch API requests to Claude Haiku 4.5 are 50% off on input and output alike, which halves the base rates of $1 and $5 per million tokens to $0.50 and $2.50.

Your friend's second point refers to the beta header `output-300k-2026-03-24`, which allows up to 300k output tokens on the Message Batches API for certain models. Claude Haiku 4.5 is not among the models listed for that beta. Claude Haiku 5.5, the current Haiku model, is on the list, so it is the Haiku to look at for very long batch outputs.